Claude Code is used inside Postman as well as being a place where Postman offers integrations. Anthropic's case study reports that Postman adopted Claude Code across its own engineering teams for daily API collaboration and testing. This internal adoption is listed alongside the Claude Code plugin, Claude connector, and Claude skill that Postman built for developers.